**Can I build with Claude from Java, including the Agent SDK?**

*Our backend is all Java. I assumed the Agent SDK ships for every language that has an Anthropic SDK. Which dependency gives me that?*

There isn't one for now: the Agent SDK is not yet available for Java. What the Anthropic Java SDK does cover is the Claude API itself, so your Java services can send requests to Claude models and read the responses. It also supports tool use with annotated classes, meaning tools that you describe through annotated Java classes. That annotated-class style of tool use is a beta feature. Plan your Java work around those two capabilities, direct Claude API calls and beta tool use with annotated classes, and leave the Agent SDK out of the Java design.